A requested OAuth `scope` can disappear without warning when some releases of the `ant` CLI read it from standard input. This matters when creating a `wag` credential for workload authorization grants, the Claude Managed Agents beta (available by request on the Claude API) that lets agents call MCP servers as themselves. Putting the whole `auth` object on the command line avoids the loss:

```bash
ant beta:vaults:credentials create --vault-id <vault_id> --display-name Tickets \
  --auth '{type: wag, mcp_server_url: "https://mcp.example.com/mcp", scope: "tickets:read"}'
```

The flag that does this is `--auth`.